The **Configure** link sits in the footer of every reply that Claude Tag posts in a Slack channel, and replies in DMs do not have it. It controls two things for that single channel: the channel's instructions, and whether Claude replies there without being @-mentioned. Members of the channel can change these unless an admin has restricted editing. Channel managers can change them for the channels assigned to them.